**How to find disabling combinations in the Claude Security plugin's configuration interaction audit**

In stage 3 of the attack-surface-analysis skill in the Claude Security plugin for Claude Code, a disabling combination is a set of two or more runtime options under which a security feature does not run, runs vacuously (the check executes but is trivially true), or is bypassed. Claude finds these by starting at each enforcement point, the code location where a security check executes, and working backward.

1. Extract the condition under which enforcement runs. Apply the configuration's resolution order and its normalization writes (places where one option's value rewrites another's), and state the condition in terms of the values an operator sets. Operators choose the pre-normalization values and reason about those.
2. Collapse non-boolean options into security-distinct value classes. For an enum these are its value classes; for a number they are boundary and sentinel values such as zero, unlimited or empty.
3. Evaluate every row of the resulting truth table. Real guards reference few options, so the table stays small enough to check exhaustively.
4. Mark as a candidate each assignment in which enforcement does not run or runs vacuously.
5. Drop candidates that involve a self-describing disable switch for the feature, and drop combinations whose joint effect is already known because it is rejected, warned about or documented.
6. Compute the minimal disabling set for every candidate that survives.
7. Check the inverse route. Some option-gated paths reach the same protected handlers or resources without passing through the enforcement point at all. The point's own guard never shows these bypasses, so enumerate the paths that lead to the protected resource and go through the audit's list of interaction patterns.